**Intune: Win32 app or line-of-business app for Claude Desktop?**

*I've pushed plenty of `.msix` packages as line-of-business apps. Same routine for Claude Desktop on 3P?*

It depends on whether you keep auto-update on. This applies when you provision the Windows `.msix` package for Claude Desktop on third-party (3P), the standard app with a managed configuration for third-party inference.

- **Auto-update enabled:** deploy the package as a Win32 app, use Anthropic's install and detection scripts (https://downloads.claude.ai/releases/enterprise/intune/Claude-Intune-README.md), and set the app's **Install behavior** to **System**.
- **Auto-update disabled** with the `disableAutoUpdates` setting: deploy the package as a line-of-business app in device context, and assign it to a device group.

Your usual line-of-business routine therefore matches only the case where auto-update is disabled.